**`bundles.targets.delete` for Claude Tag (Anthropic TypeScript SDK, beta)**

`client.beta.organization.claudeTag.bundles.targets.delete` deletes one target from a Claude Tag bundle. It takes `targetID` first and a parameters object second. The beta method issues DELETE /v1/organizations/claude_tag/bundles/{bundle_id}/targets/{target_id} and returns a `BetaClaudeTagDeletedBundleTarget`, a separate type from the `BetaClaudeTagBundleTarget` returned by `create` and `retrieve`.

```ts
// DELETE /v1/organizations/claude_tag/bundles/{bundle_id}/targets/{target_id}
// -> BetaClaudeTagDeletedBundleTarget
client.beta.organization.claudeTag.bundles.targets.delete(targetID, { ...params })
```